Adding or removing several configuration values in one step became possible in Claude Code on April 2, 2025. A user could list the values with commas between them or with spaces between them, and either separator was accepted. Version 0.2.37 brought this behavior to a pair of commands, `claude config add` and `claude config remove`.